On the same morning, a docketing clerk at a cosmetics brand gets a new registration certificate and a receipt for a fee paid on an older patent. Two modes of the portfolio skill in Anthropic's claude-for-legal ip-legal plugin cover these tasks.

```
/ip-legal:portfolio --add
```

This walks through the new asset interactively: type, jurisdiction, number, dates, owner and business owner. If the jurisdiction isn't built in, it captures a custom rule.

```
/ip-legal:portfolio --update
```

This records a maintenance filing or fee payment, syncs with the IP management system, or changes an asset's status. Before any deadline is set to `filed`, the skill tells Claude to enforce the consequential-action gate. Across the plugin, consequential actions such as filing, sending and executing are gated behind explicit confirmation.